To choose between two features of the Claude apps, ask whether the material should always be present or should appear only for a certain task. Background knowledge that Claude needs in every chat of one body of work belongs in a Project, where it is loaded all the time for that project's chats. A procedure that Claude should pick up only when your request calls for it belongs in a skill.